**Q: I keep saying "sure, I'll do that" in random Slack channels and then forgetting. Can Claude keep track of those for me?**

Yes. With Claude Tag, which is Claude working inside Slack, you create a channel that holds only you and Claude (add it with `/invite @Claude`) and use it as the place where your commitments collect. Each time you agree to something in another channel, get it into your own channel in one of two ways: forward the message where you agreed, or write a short note there saying what you promised. Claude works from your channel's history, so the forwarded messages and notes are what it tracks. Once they are there, you can schedule a weekly sweep that lists the ones still unfinished.